Halfway through a board meeting with directors dialing in from three continents, Kwame's note-taking service lost its stream and stopped trying to get it back. He wants it to hold on longer next time.

Mid-stream reconnection is what he needs to tune. In the RTMS (Real-Time Media Streams) bot example that ships with the partner-built Zoom plugin for Claude, a closed WebSocket triggers retries with exponential backoff, such as 2s, 4s, 8s, and the bot stops after a set number of tries.

`reconnect_max_attempts` sets that number and defaults to 3. The example advises increasing it for critical meetings or an unstable network, and decreasing it for cost-sensitive batch processing. `reconnect_base_delay_ms`, the first delay, defaults to 2000 (2s); it should go up for international connections and down on a local network. For an important, international board call, Kwame raises both.